`claude-opus-5-5` is the model ID, the string that identifies Claude Opus 5.5 on a platform. It is the ID on the Claude API, Microsoft Foundry, Claude Platform on AWS, Claude Models on Google Cloud (Google managed), and Claude Models on Google Cloud (Anthropic managed). Amazon Bedrock is the exception, as its IDs for Claude Opus 5.5 add a prefix to this string.